**Inputs, outputs and paths beyond the typed surface: a textbook passage on the Anthropic Ruby SDK**

A client library describes an API through named methods, parameters and response fields. Anything outside that description is called undocumented. The Anthropic Ruby SDK handles three cases, which differ in what is unknown.

**An unknown input.** When the endpoint is familiar and the parameter is not, the extra value goes under `request_options:`. The key selects its location: `extra_query` for the query string, `extra_body` for the request body and `extra_headers` for headers.

```ruby
anthropic = Anthropic::Client.new
message = anthropic.messages.create(
  max_tokens: 1024,
  messages: [{role: "user", content: "Hello, Claude"}],
  model: :"claude-opus-5-6",
  request_options: {extra_query: {my_query_parameter: "example"}}
)
```

These options take precedence. If an `extra_` entry shares its name with a documented parameter, it overrides that parameter. For security reasons, they should carry trusted input data only.

**An unknown output.** A response property with no documentation remains readable. Square brackets and a symbol retrieve it:

```ruby
puts(message[:my_undocumented_property])
```

**An unknown path.** When the endpoint itself is undocumented, `anthropic.request` sends a call assembled from its parts: `method:`, `path:`, `query:`, `headers:` and `body:`.

```ruby
response = anthropic.request(
  method: :post,
  path: '/undocumented/endpoint',
  query: {"dog": "woof"},
  headers: {"useful-header": "interesting-value"},
  body: {"hello": "world"}
)
```

Because the call still passes through the client, it keeps authentication, retries and similar benefits, which a hand-built HTTP call would have to reimplement.